**Q: We have one sprint to reduce Claude costs and a dozen ideas on the whiteboard. Fast mode and a multi-agent rewrite are at the top. Should they be?**

No, both belong near the bottom. Anthropic ranks the cost levers on Claude Platform in this order:

1. Prompt caching
2. The 1-hour cache duration
3. Input trimming
4. Tool search
5. Data files through code execution
6. The Batch API
7. A prompt audit against the current model
8. Upgrading the model
9. Lower effort
10. Re-running failures
11. Asking for shorter answers
12. Raising `max_tokens`
13. The advisor
14. The orchestrator
15. Fast mode

Your multi-agent rewrite is the orchestrator at step 14. Fast mode comes last, and it buys speed at twice the standard token prices without saving anything. Start the sprint with caching.